To see how Claude Code's auto mode holds up in production, Anthropic spoke with teams at Nuro, Gusto and Garner Health, who rely on it day to day to weigh speed against safety. In auto mode, a classifier screens an agent's actions in place of per-command approval prompts. Anthropic published those teams' accounts on August 7, 2026, in a piece by Molly Vorwerck titled "Running auto mode in production."